**I break out of my Managed Agents loop as soon as I see `session.status_idle`. Why does it quit with tool calls unanswered?**

Idle alone doesn't mean the turn is over; check the stop reason. The TypeScript reference loop for Claude Managed Agents (beta) sets its `done` flag only when `stop_reason.type` is something other than `requires_action`:

```typescript
case "session.status_idle":
  done = event.stop_reason.type !== "requires_action";
  if (done) calls.clear();
  break;
case "session.status_running":
case "user.message":
case "user.define_outcome":
  done = false;
  break;
case "session.status_terminated":
case "session.deleted":
  calls.clear();
  break;
```

The flag goes back to false on `session.status_running`, `user.message` or `user.define_outcome`, so an earlier finished turn in the history doesn't end the loop. The pending `calls` map is emptied when a turn finishes, and also when the session is terminated or deleted.